**Review of a team's draft Claude Tag cheat sheet**

A team drafted five lines about models in Claude Tag, which is Claude in Slack. Each line needs a correction.

**Draft: "Anyone on a paid Claude plan can pick a model in Slack."**
Claude Tag, including model choice, is available on Team and Enterprise plans. Free, Pro, Max, and Ultra are excluded, as are third-party deployments. The available models also depend on the organization.

**Draft: "Check the footer of Claude's acknowledgment to verify a switch."**
The acknowledgment is written before the switch takes effect, so its footer names the previous model. The new model shows in the footer of the following reply, and if the session can't switch to the requested model, Claude says so in that same reply.

**Draft: "A Claude Tag admin sets the organization-wide default model."**
In Claude Tag admin settings, the organization-wide default is set by an Owner, who can also set one for a workspace or channel. A Claude Tag admin can set it for a workspace or channel.

**Draft: "Fast mode is always available."**
Fast mode, which gives faster output at a higher cost per token, works only after an Owner allows it for the organization. Then this command, sent in the thread, turns it on, and Claude replies to confirm:

```text
@Claude !fast
```

**Draft: "Fast mode stays on for the channel until turned off."**
It applies to one thread, and new threads start at standard speed. It ends with `@Claude !fast off`, with a request to switch models, or when the thread's session is replaced, for example by a restart.